# How to Configure a Zoom App for the Layers API

These steps follow the Layers API reference in the Zoom plugin of anthropics/knowledge-work-plugins. The Layers API (v1.5) belongs to the Zoom Apps SDK and draws immersive video layouts and overlays on a camera feed.

**1. Check the client version.** Zoom Client v5.10.6 or newer is required. Expect the Marketplace to list the app under the category "Immersive App" once it uses the Layers API.

**2. Declare the capabilities.** Capabilities are the SDK method and event names that the app lists in `zoomSdk.config`. The Layers API needs fourteen of them, passed with version `'0.16'`:

```javascript
await zoomSdk.config({
  capabilities: [
    'getRunningContext',
    'runRenderingContext', 'closeRenderingContext',
    'drawParticipant', 'clearParticipant',
    'drawImage', 'clearImage',
    'drawWebView', 'clearWebView',
    'postMessage', 'onMessage',
    'sendAppInvitationToAllParticipants',
    'onMyMediaChange',
    'onRenderedAppOpened'
  ],
  version: '0.16'
});
```

**3. Watch the spelling of one name.** The plugin's reference warns that the official guide writes `clearWebview`, with a lowercase "v", in one of its config examples. The actual method is `clearWebView` in camelCase, so the capability list should use that form even when it was copied from the official guide.

**4. Check the result when starting to render.** With configuration done, the app can start a rendering context, for example with `await zoomSdk.runRenderingContext({ view: 'camera' })`. If the `aomhost` package still needs to be downloaded, `runRenderingContext` returns a non-success result, so the app should look at what comes back before drawing anything.